Managing ads on nine platforms by chatting with AI is the stated purpose of one plugin in the Claude marketplace. The platforms are Reddit Ads, Snapchat Ads, Apple Ads, ChatGPT Ads, LinkedIn Ads, TikTok Ads, Microsoft Advertising, Meta Ads and Google Ads. An advertiser who wants to work with any of them through chat can look for the plugin under the name Opus Growth.